**I've only just started using Claude. Code with Claude is meant for seasoned engineers only, isn't it?**

No. Anthropic describes Code with Claude as designed for software developers, engineers and technical leaders who are building with AI, and it says sessions are tailored to different levels. That range runs from people just getting started with Claude to experienced builders, so a beginner falls within the intended audience. The related event Code with Claude London: Extended, dated 20 May 2026, was aimed more narrowly, at independent developers and early-stage founders.